**Hourly buckets?**

*Need a per-hour chart of Claude Code sessions. Which granularity option does the Claude Code Analytics API take, and how long is the lag?*

There is no granularity option. The Claude Code Analytics API provides daily aggregated metrics only: you pass one UTC date in `starting_at` and get the metrics for that single day. The remaining request parameters, `limit` and `page`, control pagination.

As for lag, activity typically appears within 1 hour after the user completes it, and responses include only data older than 1 hour. The API therefore suits daily reports and trend dashboards, and it is not a real-time source. For real-time monitoring of Claude Code, consider the OpenTelemetry integration instead.